**The own server certificate option and MCP tunnel setup**

The "your own server certificate" option is one of the certificate options for a Claude Enterprise MCP tunnel install. With this option selected, the tunnel's setup doesn't run. It is also the option that `kubectl apply` requires, so a tunnel deployed with `kubectl apply` doesn't run setup, and the repair of running setup again doesn't apply to it.